Deciding which part of an agent's outbound request receives a credential became configurable in Claude Managed Agents on June 30, 2026. A vault's environment variable credential could have its value substituted at egress into the request body, into the request headers, or into both places. The setting that made this choice was `injection_location`.